`video-spotlight-change` is a video event in the Zoom Video SDK for Web that fires when the spotlight list changes. The payload has a single field, `spotlightList`, which is an array. Each element of that array is an object containing a numeric `userId`, so a handler reads user IDs from the list.

```typescript
client.on('video-spotlight-change', (payload: {
  spotlightList: { userId: number }[];
}) => {});
```